A marketing agency gives its copywriting agent a style guide marked as not writable. Midway through a session, the agent runs a shell command that edits the guide, and its later file reads show the edited text. The developer suspects a bug.

This is expected in Claude Managed Agents (beta) self-hosted sandboxes. A memory store is hosted by Anthropic, and the Python, TypeScript or Go `EnvironmentWorker` places a working copy under `/mnt/memory/`. Marking a store `read_only` protects it from upload, so the edit does not reach the hosted store. It does not protect the local copy from modification.

`bash` can still change the local files, and later tool calls in that session read the changed copy until the store next changes that memory. Disabling `bash` or mounting the path read-only prevents such edits.